**I'm new to security work. How would I find out whether sensitive data has ended up in our Claude Enterprise chats?**

Two integrations built on the Claude Compliance API address this. On Claude Enterprise, that API gives connected security tools access to conversation content, including chats, uploaded files, and projects.

Teleskope scans Claude Enterprise conversations and files for sensitive data that is already present. It helps security teams find and investigate the exposure and enforce their data security policies.

Strac uses the Compliance API to detect sensitive-data exposure too, and it also monitors usage and generates audit-ready security insights.

Before either can connect, your organization's Primary Owner must enable the Compliance API, and someone with the Primary Owner or Owner role creates an access key.